**Setting up file editing on `claude-opus-5-6`. The `type` field seems to need a dated version. Which one?**

For Claude 4 and later models, `claude-opus-5-6` among them, the text editor tool's type is `text_editor_20250728`. That tool is the Anthropic-defined one that lets Claude view, create and edit text files through your application. Don't mix up the two strings in the definition: `type` takes `text_editor_20250728`, while `name` takes `str_replace_based_edit_tool`, which is also the name that appears on Claude's `tool_use` blocks. A minimal Messages API call in Python:

```python
client = anthropic.Anthropic()

response = client.messages.create(
    model="claude-opus-5-6",
    max_tokens=1024,
    tools=[{"type": "text_editor_20250728", "name": "str_replace_based_edit_tool"}],
    messages=[
        {
            "role": "user",
            "content": "There's a syntax error in my primes.py file. Can you help me fix it?",
        }
    ],
)
```